**Review Checklist for a Differentiated Science Lesson**

Each item reflects a rule in the science reference of Anthropic's `k12-lesson-differentiation` skill. A "yes" to any question marks something to fix.

**Below-level scaffolds (rule R4)**
- Is the explanation given away before students investigate?
- Do below-level students get a reading or video while others investigate?
- Has the phenomenon been simplified for them?
- Does a support rely on keywords, as in "Look for the word 'heat' — that means energy transfer"?
- Does a support station reveal the answer?
- Is literacy-only scaffolding standing in for science practice scaffolding?
- Does a second scaffold on a task cover the same cognitive ground as the first? The primary scaffold is picked first, and another is kept only if it adds a genuinely different mode.

**Required infrastructure (rule R5)**
- Is any of the five inline elements missing from the lesson plan? They are the formative check, the anchor activity, flexible-grouping language, per-level misconception notes and the sensemaking conflict prompt.
- Does any of the three tier worksheets lack the closing prompt "What are you still wondering about?" It is stored as `shared.reflect_prompt`.
- Is that prompt absent from a tier's Worksheet tasks line in the plan? A task that is printed but never mentioned in the plan counts as a failure.

**Invisible modifications (rule R6)**
- Does a worksheet comment on a scaffold that has been removed? When a structured observation sheet used in Task 1 is gone by Task 3, its absence is silent. Labels and asides such as "Try it without the frame" or "(No template this time)" should be deleted.